Setting up and repairing a participant's machine in Anthropic's Agent Battle workshop can be done through Claude Code. After launching it with

```bash
claude --permission-mode acceptEdits
```

a participant types `/cwc-setup` to prepare the Minecraft server and bot, and turns to `/cwc-fix` when something goes wrong. Both commands are defined in the `.claude/commands/` directory under `agent-battle/` in `anthropics/cwc-workshops`. The troubleshooting playbook that Claude Code reads for this workshop is the file `CLAUDE.md`.